Community-garden volunteers use a plot-booking helper whose maintainer sticks to the Sonnet and Haiku families. When the helper regenerates the season's watering schedule, it stops answering for minutes. The maintainer wants it to stay responsive without leaving those families.

Async tools in Claude Managed Agents address this: a script written by the agent waits for the slow tool's result, so the conversation continues. The feature is in beta on select models. Among Sonnet and Haiku models, the supported ones are Claude Sonnet 5.6, Claude Sonnet 5.5, Claude Sonnet 5, and Claude Haiku 5.5. All four are available for it on the Claude API, Claude Models on Google Cloud (Anthropic managed), and Claude Platform on AWS.

With one of those models chosen, the maintainer sends the beta header `managed-agents-2026-04-01` and includes this setting when creating the session:

```json
{"async_tools": {"type": "enabled"}}
```